Keeping most of an agent run at a small model's cost, while paying for frontier-level reasoning only at the moments that call for it, requires a different structure from the usual orchestrator setup. Commonly, a larger model breaks up the work and hands pieces to smaller workers. Anthropic described the reverse in April 2026: the cheaper executor model (Sonnet or Haiku) stays in charge and escalates to Opus for guidance, so decomposition, a worker pool and orchestration logic are all absent. This inversion of the sub-agent pattern is Anthropic's advisor strategy.